**How to release workers and shut down after a day of testing**

Creating many throwaway sessions on the development Docker Compose stack of self-hosted Claude Managed Agents uses up its workers. A worker is the part of the stack that runs a session's sandbox container. There are 10, and each handles one session's container at a time. A session claims a free worker at creation, and one that never receives a message holds on to it for up to an hour. Once all 10 are claimed, tool calls from any further session wait.

1. In the terminal you use for `docker compose`, print the session ID behind each sandbox container:

   ```bash
   docker ps --filter label=cma-server.sandbox --format '{{.Label "cma-server.session"}}'
   ```

   A session that is still waiting for a worker won't appear, because it has no container yet.

2. Switch to the terminal where the `ant` CLI points at your server. If a chat is open, leave it with Ctrl+C. Archive each listed session that you no longer use:

   ```bash
   ant beta:sessions archive --session-id <session-id>
   ```

3. If a tool call was stuck, reconnect to its session, whose ID is stored in `SESSION_ID`:

   ```bash
   ant beta:sessions connect "$SESSION_ID"
   ```

   The call completes when a worker picks up that session.

4. When you are done for the day, go back to the `docker compose` terminal and stop the stack:

   ```bash
   docker compose down --remove-orphans
   ```

   The containers are removed. The database survives, and so do the volumes that hold your sessions' files.